`order_by` names the field that the Compliance API chat list (List chats, Claude Enterprise) sorts on, and it defaults to `created_at`. Results ascend by that field, with `id` breaking ties. Each response includes `has_more` and the opaque cursors `first_id` and `last_id` for paging. In organization-wide queries, those without `user_ids[]`, time bounds have to agree with the sort: `updated_at.*` bounds go with `order_by=updated_at`, and `created_at.*` bounds go with `order_by=created_at`.